**Canceling a `CompletableFuture` in the Anthropic Java SDK**

The `CompletableFuture` returned by an asynchronous API method of the Anthropic Java SDK became a way to stop the request in version 3.19.0 (2026-12-09). From that release, canceling the future aborted the HTTP request in flight, sent no further retry, and closed a response that still arrived. Earlier versions let the request run to completion in the background. The behavior needs Java 9 or later. Two ways of ending a future are exceptions: `orTimeout` and `completeExceptionally` still leave the request running.